How many times does a company sign when it has four Claude organizations? A construction-estimating vendor has booked an afternoon to click through the same agreement in each one before offering zero data retention (ZDR) to its customers.

If the organizations are linked in Anthropic's Verification Portal, a single acceptance is enough. The Platform Zero Data Retention terms are accepted once, under **Programs**, and it must happen in an organization that is on the Claude API. That acceptance extends to each linked organization meeting two conditions: it isn't HIPAA-ready, and it is set to **Customer use**.

For any linked organization on a cloud platform, the vendor asks its Anthropic account team to check the **Customer use** setting. Timing matters too: accepting too early can give ZDR to end customers who aren't eligible, so the vendor should first read up on how to separate eligible traffic.